project-artifact, Anthropic's plugin for living project status pages, stores its per-project state locally. That state consists of the config and the latest render of the page, and it lives in the plugin's data directory on the user's machine. The published artifact, meaning the status page put online with Claude Code's `Artifact` tool, is the copy meant for sharing.